Reading a reply in C# from Claude in Amazon Bedrock comes down to a type check: loop over `message.Content` and keep the items whose `Value` is a `TextBlock`. The user turn is built as a `UserMessageParam`, and the call is awaited.

```csharp
using Anthropic.Bedrock;
using Anthropic.Models.Messages;

var client = new AnthropicBedrockMantleClient(new() { AwsRegion = "us-east-1" });

var message = await client.Messages.Create(new()
{
    Model = "anthropic.claude-opus-5-5",
    MaxTokens = 1024,
    Messages = [new UserMessageParam { Content = "List two uses for a hash map." }],
});

foreach (var item in message.Content)
{
    if (item.Value is TextBlock block)
    {
        Console.WriteLine(block.Text);
    }
}
```

The client for the `bedrock-mantle` endpoint is `AnthropicBedrockMantleClient`, which `dotnet add package Anthropic.Bedrock` makes available.